**The Python call `client.beta.organization.external_storage.create`**

This Anthropic Python SDK method registers a bucket for customer-owned storage under Enterprise Frontier Safeguards (EFS, in beta). It accepts a `display_name` and a `provider_config` that identifies the Amazon S3 bucket. The returned object exposes `id` and `status.type`. Authenticate with an `org:admin` access token in `ANTHROPIC_AUTH_TOKEN`, with `ANTHROPIC_API_KEY` unset.

```python
import anthropic

client = anthropic.Anthropic()
storage = client.beta.organization.external_storage.create(
    display_name="Claude retention",
    provider_config={
        "type": "aws",
        "account_id": "111122223333",
        "bucket_name": "acme-claude-retention",
        "region": "us-east-1",
    },
)
print(storage.id, storage.status.type)
```